A sign-making shop's quoting chat pulls proofs from a remote design server. PNG proofs appear, but SVG logos, a blinking neon mock-up and tiny color swatches sometimes turn into a line of text.

The shop reaches that Model Context Protocol (MCP) server through the MCP connector (beta) in the Messages API, with the `mcp-client-2026-11-21` header that enables images from tools. Even with the header, the API can leave an image out because of the image itself:

- Its format is something other than JPEG, PNG, GIF or WebP.
- It is animated.
- It is very small.
- The images are too large, or there are too many of them.

Having the server return a few still proofs of moderate size in one of the four formats avoids these particular causes. Other causes remain possible, so the chat should check each block's `type`, because an omitted image is replaced by a `text` block.